**A silent log versus a logged failure after renewal**

Silence and an error mean different things when a Claude Enterprise MCP tunnel never logs `TLS certificate reloaded`. If `mcp-proxy` reports no failure, ask how the files were written. Using `mv` or `install` on Docker Compose calls for creating both containers again, which starts them on the new files. Otherwise the proxy never saw them, so confirm that they went to this install. The files need correcting, and the proxy is still serving the old certificate, when the log shows `reload cert failed` with no reload after it.